`client.organization.academy.enrollments.list` is the Anthropic Python SDK method that lists a Claude Enterprise organization's Claude Academy enrollments (one member's record in one course) through the Admin API:

```python
client = anthropic.Anthropic()

enrollments = client.organization.academy.enrollments.list(
    order_by="updated_at", order="asc", limit=1000
)
```

With `order_by="updated_at"` and `order="asc"`, the list begins with the enrollment that changed longest ago. That order lets the next run start at the last enrollment that was read.